**Q: I'm reading latency_stats.py in the Claude Cookbooks and trying to work out how a result line says which configuration produced it. What does Sweep look at?**

Among the fields that `Sweep` in `latency_stats.py` reads from each task attempt are `round`, the six `Config` fields, and `caching`. The six `Config` fields are `model`, `effort`, `thinking`, `speed`, `loop` and `commentary`.

The `caching` field is listed in addition to those six. Its value is "on" in `sweep.jsonl` and "off" in `baseline.jsonl`, the two result files that share this layout in the `latency_optimization/results` folder. The latency optimization notebook's Prompt caching section relies on `caching` to compare the baseline with and without caching. `Sweep` also reads task identifiers, correctness, timings and token counts from the same lines.